At ten in the morning, a high school chemistry teacher named Dmitri tells Claude that his second-period class has switched to shorter lab sessions. After lunch he plans to open a fresh conversation to draft a worksheet. His question is whether he has to wait until tomorrow before Claude can draw on what he said that morning.

He does not need to wait a day. Claude's memory is a set of separate entries, each filed under a category, and Claude reads and updates those entries while the user is talking. Because the updating happens during the conversation, what Dmitri says in the morning can carry into his next conversation right away. Before Anthropic made this change, Claude's memory was one summary written once a day.